**Two provider blocks, one key location: same attachment steps?**

*We run the Anthropic Terraform provider against the Claude API for one stack and Claude Platform on AWS for another. Both encryption keys are stored in the same place, so I assumed one runbook would cover attaching them to workspaces.*

You need two runbooks. The key's storage location doesn't decide the procedure. The platform that each provider block uses does, and the Claude API, Claude Platform on AWS and Claude Models on Google Cloud (Anthropic managed) each have their own steps.

Your runbooks can share two lines. First, grant Anthropic access to the key before attaching it. Second, treat the attachment as permanent, because a key attached to a workspace can't be detached or replaced afterwards.